**Q: Our people log in to Claude for M365 with their Claude accounts. IT wants a usage feed for reporting and finance wants costs to charge back. Which tool serves which request?**

There is a separate tool for each. For the IT request, use the Claude Enterprise Analytics API, which feeds per-user, per-surface, and per-organization usage aggregates into a BI or reporting pipeline. For the finance request, download the CSV exports of Team and Enterprise plan usage from the usage analytics dashboard in the admin console. Those files include per-seat and per-surface spend, which suits chargeback.

Both options fit your setup because your users sign in to Claude for Excel, PowerPoint, Word, and Outlook directly with Claude accounts. A deployment through a third-party platform would track usage and spend through the cloud provider's billing console and the gateway's logging instead.